A usage limit or an outage can cut off a round's workers in the math-proof plugin's multi-agent skill, and the skill names that as the most likely reason when too few queries end up answered or partial. The message Claude is instructed to give also says that the run's files remain intact. To continue, the user waits until the cause has cleared and then enters the same `/math-proof:siege` line in the same directory. Claude delivers this report when the run halts under the FLOOR rule.